Signing in with a Claude Enterprise account and connecting directly to Anthropic, with no cloud provider or gateway in between, are the two conditions that bring a command-line coding session under an organization's Business Associate Agreement (BAA) through the HIPAA configuration. That configuration is the Claude Enterprise organization setting that extends the BAA to sessions in local mode. The feature in question is Claude Code in the terminal, which is open to any member whose seat includes Claude Code.